Prerequisites for `runc` sandboxes in self-hosted Claude Managed Agents cover three things: the cluster, the nodes and one file. `runc` is the standard container runtime, used on Kubernetes nodes that can run neither gVisor nor Kata.

- The cluster is outside Google Kubernetes Engine (GKE) and, apart from the sandboxed runtime, meets the requirements for other clusters.
- The nodes run sandboxes and nothing else.
- The sandbox values file, `cma-values.yaml`, has a `platform` of `eks`, `aks`, or `generic`.